**The drift report Claude Cowork drafted is useful, but it doesn't read like ours and I can't tell which findings to double-check. Any tips?**

Two small changes address those two problems. For format and tone, drop an example you like into the working folder, and Claude matches its structure and voice. For knowing what to verify, add this phrase to your review prompt:

```
flag anything you're not confident about
```

The flags show you where to look first when you review the draft. Both practices apply to the design system drift review in Claude Cowork, where Claude compares shipped screens and open PRs in a folder with your design system.